`onVideoCanvasSubscribeFail` and `onShareCanvasSubscribeFail` are the two canvas callbacks of `IZoomVideoSDKDelegate`, the C++ event interface of the Zoom Video SDK for Windows, and both report a failed canvas subscription. Each receives an `IZoomVideoSDKUser*` and a `void* handle`. The video version alone carries a `ZoomVideoSDKSubscribeFailReason`, as its first parameter, while the share version ends with an `IZoomVideoSDKShareAction*`. The signatures are from the Windows API reference in the partner-built Zoom plugin of Anthropic's knowledge-work-plugins repository.

```cpp
virtual void onVideoCanvasSubscribeFail(ZoomVideoSDKSubscribeFailReason fail_reason,
                                       IZoomVideoSDKUser* pUser, void* handle) = 0;
virtual void onShareCanvasSubscribeFail(IZoomVideoSDKUser* pUser, void* handle,
                                       IZoomVideoSDKShareAction* pShareAction) = 0;
```